**Why plain chunks retrieve badly**

A graduate student, Tomás, built a search tool over academic papers in his field. He cut each paper into pieces, stored them in a vector database, and expected good matches. One stored piece reads only "the second method performed worse under these conditions." Nothing in it says which paper, which method or which conditions.

This is the weakness of standard chunking in a RAG (retrieval-augmented generation) pipeline. An individual chunk carries no record of its origin or of how it relates to the rest of the source document, and that missing information can lower retrieval accuracy. Contextual retrieval with Claude is the remedy. Before indexing, Tomás sends each chunk and its paper to Claude, asks for a brief snippet placing the chunk within the paper, and stores the snippet joined to the chunk.